**Q: I keep mixing up Discernment and Diligence in the AI Fluency framework. What separates them?**

In the 4D Framework for AI Fluency, Discernment is about evaluation and Diligence is about responsibility. Discernment means thoughtfully and critically evaluating AI outputs, processes, behaviors and interactions. You assess quality, accuracy and appropriateness, and you determine areas for improvement. Diligence means using AI responsibly and ethically, which includes making thoughtful choices about AI systems and interactions, maintaining transparency, and taking accountability for AI-assisted work. Judging whether a draft from Claude is accurate is Discernment, while owning the finished piece and being open about the AI's part in it is Diligence.